To verify coordinate scaling between image pixels and screen pixels in the computer-use-best-practices quickstart (Anthropic's claude-quickstarts repository), the README says the fastest method is to click on a returned screenshot. The image-pixel position goes into the closest `coordinate` field, and the corresponding screen-pixel position is displayed. If a red banner is visible, Screen Recording or Accessibility permission has not been granted in macOS. Both features belong to the tool panel, the quickstart's page for exercising tools manually without the model.